A platform engineer at an education company maintains a shared system prompt template for every Claude Opus 5 agent. She is considering adding a blanket instruction that each agent get a stronger model's review before changing anything.

Anthropic offers such text for the beta advisor tool, which lets an executor model consult an advisor model mid-generation. This Opus checkpoint prompt directs design, architecture and risk questions to the advisor and requires a call before the first state-changing action. It does not belong in a default template. Opus executors typically call at an appropriate rate already, and a close variant tested roughly flat on a mixed workload because of over-calling.

The condition for adding it is observed behavior: the Opus executor skipped the advisor on tasks where a consult would have helped. She should leave the template unchanged and add the checkpoint only to agents showing that gap.